An integrations specialist at a travel agency is giving Claude the address where the agency's OAuth server issues tokens. His notes list it with a port number and a query string on the end, and he wonders how much of it to keep.

In Claude Tag, the **Connect an authorization server** dialog under **Federated agent access** has a **Token endpoint** field with specific rules. The endpoint may have a path, unlike a gateway address, which is a host only. It may not have a port, a query, a fragment, or sign-in details.

An entry like this is rejected for its port and query:

```
https://auth.example.com:8443/oauth2/token?tenant=travel
```

This form is valid:

```
https://auth.example.com/oauth2/token
```

He should enter the public address that the server answers on. The connection must be made by an organization Owner or an admin with full Claude Tag management permission.